Priya has token checking working on her clinic-scheduling MCP server, but she is unsure what her check should hand back once a token passes. Her first attempt returned `true`.

In the MCP TypeScript SDK example for protocol version 2026-07-28, the verifier `verifyAccessToken(token)` returns an `AuthInfo` object, a type from `@modelcontextprotocol/server`. It is filled from `payload`, the claims that `jwtVerify` from `jose` has verified:

```typescript
return {
  token,
  clientId: String(payload.client_id ?? payload.azp ?? ""),
  scopes: typeof payload.scope === "string" ? payload.scope.split(" ") : [],
  expiresAt: payload.exp,
  resource: MCP_SERVER_URL,
  extra: { sub: payload.sub },
};
```

`clientId` comes from the `client_id` claim and falls back to `azp`. `scopes` is the `scope` claim split on spaces, and `expiresAt` is the `exp` claim. `resource` is the MCP server's URL, reported because the audience was already checked, and `extra` carries the `sub` claim.